A partner's OAuth server expects the app secret inside the POST body rather than in a Basic authorization header. A freelance developer has just registered the login for a client's agent and wants to confirm which method she chose.

In the Claude API's Managed Agents beta, the `mcp_oauth` vault credential returned by POST `/v1/vaults/{vault_id}/credentials` answers this in `auth.refresh.token_endpoint_auth`. That object contains only a `type`, with three possible values. The value `"none"` means the token endpoint requires no client authentication, `"client_secret_basic"` means HTTP Basic authentication with client credentials, and `"client_secret_post"` means POST body authentication with client credentials. For this partner she should see:

```json
"token_endpoint_auth": {"type": "client_secret_post"}
```

The `client_secret` that she sent in the create request is not returned, so the response confirms the method but not the secret's value.